After a product recall, Dana, who leads communications for a bicycle maker, wants to see what is being written, how people feel about it, and which way the conversation is moving. She would rather type plain requests than hand-write search strings full of AND and OR.

According to its Claude marketplace listing, the Meltwater MCP server covers this through natural language. The listing names four kinds of work: searching billions of news articles and social posts; retrieving live metrics, trends and sentiment; generating Boolean queries, the operator-based search strings that Dana avoids writing; and managing saved searches.

Each maps to part of her week. She can search for the recall coverage, pull live sentiment and trends, have a Boolean query generated, and manage the saved searches that she returns to. The server requires an active Meltwater subscription.